**Choosing a format for archives, data lakes and ASM-ready LIMS**

For long-term archival, for a data lake, or for a LIMS system that expects the Allotrope Simple Model (ASM), instrument data is best delivered with its full semantic structure and ontology URIs. The format with those properties, which also validates against Allotrope schemas, is ASM JSON. That recommendation comes from Anthropic's `instrument-data-to-allotrope` skill, in the bio-research plugin, which makes ASM JSON its default output.